A team already calling Claude's Messages API from Paris (`eu-west-3`), Melbourne (`ap-southeast-4`), or N. California (`us-west-1`) on Amazon Bedrock cannot assume that agents run there too. The Messages API spans 27 regions, while a shorter list of 14 applies to Claude Managed Agents: `ap-northeast-1`, `ap-northeast-2`, `ap-south-1`, `ap-southeast-1`, `ap-southeast-2`, `ca-central-1`, `eu-central-1`, `eu-north-1`, `eu-west-1`, `eu-west-2`, `sa-east-1`, `us-east-1`, `us-east-2`, and `us-west-2`.